**Q: Telemetry is off on my machine, yet Claude Code's big requests to api.anthropic.com are gzipped. Can I disable that?**

You can. Version 2.1.300 of Claude Code (October 14, 2026) changed large requests to api.anthropic.com to use gzip compression even when telemetry is disabled, so switching telemetry off does not switch compression off. Compression has its own control, an environment variable that turns it off when set to `0`:

```bash
export CLAUDE_CODE_GZIP_REQUEST_BODIES=0
```

The change applies to large requests sent to api.anthropic.com. Leave `CLAUDE_CODE_GZIP_REQUEST_BODIES` unset if you're happy with the compressed requests.